`anthropic.FileUploadParams` produces an expiring file in the Claude Files API when `ExpiresInSeconds` is set next to `File`. In this Go example, `report` is an opened PDF and 86,400 seconds equals one day. The metadata returned by `client.Files.Upload` exposes `ID` and `ExpiresAt`.

```go
temporary, err := client.Files.Upload(ctx, anthropic.FileUploadParams{
    File:             anthropic.File(report, "report.pdf", "application/pdf"),
    ExpiresInSeconds: anthropic.Int(86400),
})
if err != nil {
    log.Fatal(err)
}
fmt.Println(temporary.ID, temporary.ExpiresAt)
```

The code needs Claude API Go SDK 1.65.0 or later and no beta header. The expiry can't be altered later and isn't a guaranteed-deletion control.